**Q: I've got an `org:admin` OAuth token for the Claude API, so I figure I can attach any of our federation rules to a workspace from a script. Is there a catch?**

There is one, and it depends on the rule's own scope rather than your token's. Each federation rule has an `oauth_scope` value. With an OAuth token, the beta Add Federation Rule Workspace endpoint (`POST /v1/organizations/federation_rules/{federation_rule_id}/workspaces`) lets you manage rules whose `oauth_scope` is `workspace:developer` or `workspace:inference`. For a rule with any other scope, you may need a Console session instead. Keep the two scopes distinct: `org:admin` is what your token needs in order to call the endpoint at all, while `oauth_scope` on the rule determines whether that token is enough to manage it.